# Fields shared by every Claude Code hook handler

In Claude Code, a hook handler is the shell command, HTTP endpoint, MCP tool, prompt or agent that runs when an event fires and its matcher matches. Five fields are available on all handlers, whatever their kind.

Only `type` is mandatory. Its value is `"command"`, `"http"`, `"mcp_tool"`, `"prompt"` or `"agent"`. The optional `timeout` is the number of seconds before Claude Code cancels the hook, and `statusMessage` sets a custom spinner message that appears while the hook runs.

The `if` field narrows when a handler runs. It is written in permission rule syntax, for example `"Bash(git *)"` or `"Edit(*.ts)"`. Claude Code evaluates it on six events: `PreToolUse`, `PostToolUse`, `PostToolUseFailure`, `PermissionRequest`, `PermissionDenied` and `PreSkillShellCommand`. On any other event, a handler that sets `if` doesn't run at all. The field carries a single rule. It has no `&&`, `||` or list syntax, so several conditions call for several handlers, one for each.

The `once` field is honored only in skill frontmatter. When it is `true`, Claude Code can remove the hook after it has run successfully. On a tool event, such a hook should match the name of one tool, such as `Bash`. A synchronous run that fails, times out or exits with code 2 leaves the hook in place, and it runs again on the next matching event. From v2.1.359, a `command` hook also runs again after it returns a JSON block or deny decision.

```json
{
  "type": "command",
  "command": "/path/to/lint-check.sh",
  "if": "Edit(*.ts)",
  "timeout": 30,
  "statusMessage": "Linting TypeScript"
}
```